**Do I still have to send the `ce-plugins-2026-09-01` beta header when I remove a plugin installation setting? A teammate says requests fail without it.**

The header is optional. The Remove Plugin Installation Setting endpoint of the Claude Plugins API (`DELETE /v1/organizations/plugins/{plugin_id}/installation_settings/{target}`) accepts `anthropic-beta: ce-plugins-2026-09-01` but does not require it. There is one condition: a request that leaves out the beta header must send `anthropic-version`. So either keep the beta header or include a version header such as this one:

```bash
-H 'anthropic-version: 2026-10-21'
```

You also need an Admin API key with the `write:plugins` scope, and the organization must be a Claude Enterprise one without HIPAA readiness enabled; Claude Platform (Claude Console) organizations can't use the Plugins API.